**Does Claude Duet only notice messages where someone @-mentions me?**

No. Claude Duet, Anthropic's proactive agent for work, follows the chats and channels you belong to, provided you have connected them, and it flags whatever is time-sensitive even when nobody tagged you. If a teammate raises something urgent in a shared channel without naming you, Claude Duet can still bring it to your attention. A mention is therefore not the trigger. What matters is that the conversation is one you are in, that it is connected to Claude Duet, and that the item is time-sensitive.